**Pairing `task_budget` with `max_tokens`**

`task_budget` gives Claude a token target to pace against over an agentic loop, and `max_tokens` acts as the absolute ceiling that prevents runaway generation. The budget, in beta on the Claude Messages API, is advisory, so a hard cap on cost or latency calls for both, with `max_tokens` set to a reasonable value. This Python request to Claude Opus 5.6 sets the pair:

```python
client = anthropic.Anthropic()

with client.beta.messages.stream(
    model="claude-opus-5-6",
    max_tokens=64000,
    output_config={
        "effort": "high",
        "task_budget": {"type": "tokens", "total": 100000},
    },
    messages=[{"role": "user", "content": "Audit this repo for security issues."}],
    betas=["task-budgets-2026-03-13"],
) as stream:
    response = stream.get_final_message()
```